**This conversation is long** is the opening of a note that can appear in Claude Desktop on Claude for Government. The note shows the conversation's size in tokens, which are short pieces of text, roughly a word or part of one each. It does not end the conversation, and you can keep going after you see it.